**`image/jpeg`, `image/png`, `image/gif` and `image/webp` in the Claude Files API**

`image/jpeg`, `image/png`, `image/gif` and `image/webp` are the four image MIME types that the Claude Files API accepts for image analysis and visual tasks. After upload, any of them is referenced in a Messages API request the same way: an `image` content block whose `source` has type `file` and carries the stored file's ID. Images are supported on all current Claude models.

```json
{
  "type": "image",
  "source": {
    "type": "file",
    "file_id": "file_011CPMxVD3fHLUhvTqtsQA5w"
  }
}
```